A deputy general counsel needs one document to review before the kickoff meeting on hiring in Japan. She asks what Claude will hand her at the end of the planning session.

Step 6 of the international-expansion skill, in the employment-legal plugin of Anthropic's claude-for-legal repository, outputs a markdown plan. After the work-product header comes this title block:

```markdown
## International Expansion: [Country] — [Date]

**First hire target:** [date]
**Headcount (12 months):** [N]
**Roles:** [list]
**Tracker:** ~/.claude/plugins/config/claude-for-legal/employment-legal/expansion-[slug].yaml
```

The Tracker line points to the YAML file that stores the project's open items. Three sections follow. The first is "EOR vs. Entity", where EOR means employer of record. The second is "Who needs to be looped in — and what to ask them". The third is an open items table with columns for number, item, owner and status. Like all the plugin's outputs, the plan is a draft for attorney review.